URL sources and the Files API are input sources that Claude on Amazon Bedrock's `bedrock-runtime` endpoint does not support. The URL restriction applies to both images and documents. The Files API is unavailable on this endpoint as well, so neither mechanism can supply input to a Claude request sent through `InvokeModel` or `Converse`.